`promptfooconfig.yaml` is described as the heart of the Promptfoo evaluation setup for the Text-to-SQL with Claude cookbook in Anthropic's claude-cookbooks repository. It defines four sections. Prompts are imported from the `prompts.py` file. Providers configures which Claude model or models are used. Tests holds the test cases, which specify inputs and expected outputs. Output sets the format and location of the evaluation results.